A small script that lists the whole bucket every minute is what an agricultural-advice app's developer wrote to watch for new files after his test calls. He can't tell which entries matter.

With Enterprise Frontier Safeguards (EFS, in beta) on Claude Models on Google Cloud (Anthropic managed), the location to watch is specific. New Sealed Safety Data objects arrive inside the organization's folder of the bucket, under this path:

```
safeguards-data/slab/
```

He narrows the script to that path and records when the first new object appears, because only test requests are allowed until 10 minutes after that moment. These objects don't show that Transcripts or Safety Cases arrive. If another workspace already sends data to the same bucket, new objects there don't show that his change took effect, and he needs to ask his Anthropic account team before sending real traffic.